Sofia's brand-new Model Context Protocol (MCP) group has nobody signed up yet, and she wonders whether to put placeholder names in its founding document so it looks complete.

She should not. Under SEP-2149, the Final process proposal created 2025-01-15 that sets the charter template for MCP Working Groups and Interest Groups, the Membership section lists the current group members and their participation levels, if any. When no members exist yet, the section is left out.

Once people join, Sofia adds the section with each person's name and, where they have one, their level. She does not define the tiers or the membership criteria herself; those come from the governance rules in Section 1.3 of SEP-2149. That proposal is a historical record of the accepted design, so changes after finalization are not reflected in it.